Mei, a freelance business developer, dislikes memorising commands. She would like to ask about the companies on her client-facing website in the same way she would ask a colleague, and she wonders what she must learn first.

With the Leadfeeder plugin for Claude, the procedure is short. She installs the plugin and signs in with her own Leadfeeder account. After that she describes what she wants, and Claude picks the right skill from the six that the plugin contains. The request might be for a brief on today's visitors, research on a company that visited, the right contacts to reach, or a draft of personalised outreach. Since Mei is new, the plugin's instructions suggest one step before any of these: typing "Set up my Leadfeeder brief" to run the readiness check.